Setup is finished for a mobile studio's changelog tool: the agent exists, it lists GitHub's tool server, the place it runs has been created, and a login is stored. What remains is the PHP call behind the "Start" button.

That call creates a session, one run of a stored agent in Claude Managed Agents (beta). For an agent that uses an MCP server (an external tool server), the session brings together the agent reference, the environment and the vault holding the server's credentials:

```php
use Anthropic\Beta\Sessions\BetaManagedAgentsAgentParams;

$session = $client->beta->sessions->create(
    agent: BetaManagedAgentsAgentParams::with(
        id: $agent->id,
        version: $agent->version,
    ),
    environmentID: $environment->id,
    asyncTools: ['type' => 'enabled'],
    vaultIDs: [$vault->id],
);
```

Because `vaultIDs` is an array, one session can attach several vaults, which helps if the studio keeps credentials for different server URLs in separate vaults. The `::with()` form shown requires PHP SDK 1.0.0 or later.